**What a second compaction block covers**

A second compaction block on the Claude API (beta header `compact-2026-09-04`) takes in the previous summary plus every message that follows it in the new compaction request. Turns that you omit from that request sit after the new block as its kept turns. On models with preserved thinking, such as `claude-fable-5-1`, a turn's thinking can last through two compactions, but only when each of the two ran on a model with preserved thinking.